**Dedicated Snowflake user for Claude Tag**

The dedicated Snowflake user is the account an admin creates in Snowflake for the agent before adding the Snowflake connector to Claude Tag. It is given a read-only role, and that role is scoped to the databases and schemas Claude should query. The programmatic access token that the connector authenticates with is then generated for this user.